Over 1,400 clinical notes, counted from June 2025, is the volume that Anthropic's Banner Health case study reports for a pilot in oncology. The count reflects the total at the time the case study was written. The notes were processed by the Claude-powered platform that Banner Health uses for oncology chart preparation, which the health system named BannerWise.